**A report with charts grows twice over**

Take a request that combines a written quarterly report with several chart images, built for Claude Opus 4.5. Sent unchanged to Claude Opus 5.6, the prose may need as much as roughly 35 percent more tokens, and each chart at full resolution may need around triple its former count. The same holds for code that ran on Claude Opus 4.6 or 4.1. The text increase comes from the tokenizer, and the image increase from automatic high-resolution image support. Charts whose fine detail doesn't matter can be downsampled.